**One "be thorough" prompt for every feature?**

A market-intelligence platform on Claude Opus 5.6 offers contract analysis, research briefs, and quick Q&A. Contract analysis improved after a developer added Anthropic's system prompt text for full detail, which starts "Do not set yourself a word, page or item target." A product manager proposes putting it in the shared prompt for all three features.

That text should not be a default. In Anthropic's testing with Claude Opus 5.6, it made legal work more complete. It also lengthened responses to legal and research tasks by 25–35 percent and raised their cost by 15–25 percent.

The team can keep the text in the contract analysis system prompt, where missing detail was a real problem. The other two features should get it only if their output proves too terse.